Prompt caching leaves the token count of a request's context untouched. When a prompt prefix, the opening portion of a Claude API prompt, is cached, the price you pay for those tokens changes, but they occupy the context window just as uncached tokens do. For conversations that regularly approach the window limit, the relevant feature is server-side compaction, in beta for Claude 4.6 and later models and Claude Mythos Preview.